**Onboarding memo: what our Ruby service needs before it can reach Claude Platform on AWS**

Welcome to the team. Our Ruby service calls Claude through Claude Platform on AWS, which Anthropic operates and which uses AWS IAM for access control. Install the gems with `gem install anthropic aws-sdk-core`, then build the client in one of two ways:

```ruby
# both values passed explicitly
client = Anthropic::AWSClient.new(aws_region: "...", workspace_id: "...")

# both values read from the environment
client = Anthropic::AWSClient.new
```

Write `AWS` in capitals, because `AwsClient` raises a `NameError`.

The second form needs `AWS_REGION` and `ANTHROPIC_AWS_WORKSPACE_ID` to be set. If you have worked with the `AnthropicBedrock` client, you may be used to omitting the region and landing in `us-east-1`. This platform offers no such fallback, so any code you port from Bedrock has to state its region. The workspace ID is equally mandatory and also has no default. Its job is to route our requests to our Claude workspace.

AWS credentials are a separate matter from those two values. The client resolves them in this order of precedence:

1. Arguments passed explicitly to the constructor.
2. The environment variables `AWS_ACCESS_KEY_ID`, `AWS_SECRET_ACCESS_KEY` and `AWS_SESSION_TOKEN`.
3. The shared AWS profile.
4. An assumed role or instance metadata.

The order matters most on a laptop. Suppose you keep your credentials in the shared profile but exported access keys in the same shell last week for another project. The exported variables rank second and the profile ranks third, so the client uses the exported keys. Unset them when you want the profile to apply. Our servers rely on the fourth source, which means the three higher sources must be left empty there.